In Gate B of the k12-check-for-understanding skill (Anthropic's anthropics/k12-teacher-skills repository), Claude applies the error named in each row of the teacher's interpretation guide to the stem's computed quantities and states which choice results. The row's own choice passes. A different choice fails: Claude fixes whichever is mistaken, the choice or the row's claim, then checks the row it lands on. If the error can't be applied to this stem, the distractor is replaced with one the stem can produce. Constructed-response items lack distractors, so the gate checks that each response type the guide names is one a student could produce.